**Q: I'm following the Claude Academy lesson on defining tools with MCP, but in my own project rather than the course one. Which version of the Python package should I install?**

Install version 1 of the MCP Python SDK by using the requirement `"mcp[cli]<2"`. The lesson's code is written for version 1 and builds its server with the `FastMCP` class:

```python
from mcp.server.fastmcp import FastMCP
from pydantic import Field

mcp = FastMCP("DocumentMCP", log_level="ERROR")
```

The course project's setup installs version 1 for you, so the requirement only needs your attention when you set up a project yourself. The `<2` limit matters because version 2 of the SDK renamed `FastMCP` to `MCPServer`, and the first import above fails on that version.